The seating-plan agent of a concert venue hangs now and then. Its developer deleted the approval screen after handing tool decisions to the server, assuming nothing would ever wait for a person again.

The approval code has to come back. Under the `auto` permission policy of Claude Managed Agents, the server sometimes reaches no determination about a call, and the session then pauses exactly as under `always_ask`: it emits `session.status_idle` with `stop_reason.type: requires_action` and waits. The client answers with the `sevt_...` event ID of the paused call:

```json
{ "type": "user.tool_confirmation", "tool_use_id": "sevt_abc123", "result": "allow" }
```

Async tools change the signal. With them, only the call asking for confirmation waits, and `session.status_idle` might not come. The tool-use event itself still identifies the waiting call, because its `evaluated_permission` is `"ask"`.